`always_ask` and `always_allow` are the two fixed permission policies in Claude Managed Agents (beta), and they sit at opposite ends. With `always_ask`, each tool call waits for your approval. With `always_allow`, tool calls run without any check. Neither depends on a server determination, unlike the third policy, `auto`, where the server decides whether to allow a call, deny it, or ask you. For an MCP server, `always_allow` is appropriate only when you trust that server.